Halfway through a long refactoring session, Diego, a mobile developer, suspects the conversation is running short of room. He has several tools connected and a lot of saved memory, but he doesn't know which of them is taking up the space or what to do about it.

The `/context` command in Claude Code is the place to look. Context is the material the model holds during a session, and Claude Code 2.1.74 added actionable suggestions to this command. It identifies three kinds of problem: context-heavy tools, memory bloat, and capacity warnings. Along with these findings it gives specific optimization tips.

Diego types this at the prompt:

```
/context
```

He can then read whether his tools or his memory are flagged, check for a capacity warning, and follow the tips that apply to his session.